A furniture retailer's support bot uses the Claude API. After the tool list changed in the middle of open tickets, some tickets got stuck on a 400 error saying a thinking block (Claude's reasoning, sent back with the history) is "bound to a different conversation." The team wants those tickets moving again without hand-editing stored transcripts.

A beta control fits this case. Send the `thinking-binding-controls-2026-08-01` beta header and set `thinking.block_binding.prefix_mismatch_behavior` to `"drop_block"`:

```json
{
  "thinking": {
    "type": "adaptive",
    "block_binding": {"prefix_mismatch_behavior": "drop_block"}
  }
}
```

One successful retry is not the end of the job. Both the header and the field belong on the retry and on every request that follows in that conversation, so the bot can flag affected tickets and keep sending them. On Claude Sonnet 5.5 and Claude Haiku 5.5, the field works only with adaptive thinking, as shown.